**Q: I found Anthropic's k12-teacher-skills repo on GitHub. What is the file `references/social_studies.md` for?**

It holds the social studies pedagogy for `k12-lesson-plan-creation`, the skill in anthropics/k12-teacher-skills that builds classroom-ready, standards-aligned lesson plans. The skill loads `references/social_studies.md` when the subject is social studies or history. The file sets three defaults for that subject. Claude is told to follow the inquiry arc of the C3 Framework, an inquiry design framework. It is told to generate a single lesson positioned within a unit arc. And it is told to point to primary sources rather than reproduce them, although the same file has public-domain text, such as pre-1929 works and government documents, excerpted for students.